**Q: How do I read and change a Zoom account's settings through the API? And what about the locked ones?**

In the Zoom Accounts API, as listed in the Accounts reference of the Zoom plugin for Claude, account settings and locked settings each have their own path, and each path supports `GET` and `PATCH`:

```
GET   /accounts/{accountId}/settings        accountSettings
PATCH /accounts/{accountId}/settings        accountSettingsUpdate
GET   /accounts/{accountId}/lock_settings   getAccountLockSettings
PATCH /accounts/{accountId}/lock_settings   UpdateLockedSettings
```

The last column is the operation ID. Use `accountSettings` to get account settings and `accountSettingsUpdate` to update them. For locked settings, `getAccountLockSettings` reads them and `UpdateLockedSettings`, which begins with a capital letter, changes them. All four operations belong to the Accounts tag.